Months after setting up storage for a Claude-based meeting-notes product, a customer's engineer reapplies the Terraform to change how long review files are kept. He forgets the customer ID he passed the first time, and the run halts without touching anything.

The Enterprise Frontier Safeguards (EFS) Amazon S3 setup file on Claude Platform remembers the first apply's external ID, which is built from `organization_id` and, if given, `user_profile_id`:

```hcl
resource "terraform_data" "first_external_id" {
  depends_on = [aws_s3_bucket.retention]

  input = local.external_id
  lifecycle {
    ignore_changes = [input]
  }
}
```

This resource creates nothing in AWS and exists only in Terraform state. A precondition on the bucket policy compares the kept value with the current one. Role names are derived from those ids, so a different `organization_id` or `user_profile_id` would rename the roles and cut off Anthropic's access. The apply stops instead, and he reruns it with the original ids.